When professional data tools are unavailable, consensus estimates for peer companies may be taken from Yahoo Finance or Seeking Alpha; that is the only condition under which those two are listed. Otherwise the preferred providers are FactSet, CapitalIQ and Bloomberg, while actuals are drawn from companies' own 10-K and 10-Q filings. This ordering of data providers for comparables work is set out in Task 3 (Valuation Analysis) of the initiating-coverage skill, in the equity-research plugin of Anthropic's financial-services GitHub repository.